**Q: I have the Claude Security plugin reviewing pull requests in GitHub Actions. Which knobs make it more thorough or quicker, or get it to look at drafts?**

The sample workflow carries optional inputs as comments in the scan step's `with` block, and you uncomment one to use it:

```yaml
change_scan_effort: high
scan_drafts: "true"
model: opus
fast_mode: "true"
```

Setting `change_scan_effort: high` makes the scan search harder, at a higher cost. With `scan_drafts: "true"`, draft pull requests are scanned as well. The `model` input chooses the model, and `opus` is the sample's example value. Finally, `fast_mode: "true"` gives faster scans at a higher price.